**Q: We ran two weeks of tests on Claude Platform on AWS before accepting our private offer. Will the discount be backdated once I click accept?**

It won't. Discounts can't be applied retroactively to usage incurred before the private offer is accepted, so those two weeks stay undiscounted. Accept the offer before sending more traffic.

Acceptance happens in AWS Marketplace. When you sign up on the **Claude Platform on AWS** service page in the AWS Console, the console looks up any private offer associated with your account and prompts you to accept it there. For the terms of the offer itself, contact your Anthropic account representative.